Beatrice manages a community theater and has years of scripts, budgets, and grant drafts scattered across folders on her laptop. She has been uploading files to Claude one at a time. A developer friend suggested a command-line tool, but she has never used a terminal.

Claude Cowork fits her situation. It brings Claude Code's agentic capabilities to a visual interface, so she can hand off complex, multi-step tasks without a terminal. With Cowork, Claude can access local files directly, with no manual uploads, and can work on long-running tasks like research synthesis, file organization, and document generation. Beatrice can ask it to organize the folders and then generate a summary document.

Cowork is available on all paid plans (Pro, Max, Ultra, Team, and Enterprise) in the Claude Desktop app on macOS, Windows, and Linux (beta).